**`notifications/resources/list_changed` (MCP)**

`notifications/resources/list_changed` is the Model Context Protocol (MCP) notification that reports a change in the list of resources a server makes available. In specification version 2026-07-28, a server SHOULD send it when that list changes, provided the server declared `listChanged` in its `resources` capability. The recipients are clients that opened a `subscriptions/listen` stream with `resourcesListChanged: true`.

```json
{
  "jsonrpc": "2.0",
  "method": "notifications/resources/list_changed",
  "params": {
    "_meta": {
      "io.modelcontextprotocol/subscriptionId": "listen-1"
    }
  }
}
```